"Teaching your agent" is the second part of the Claude Platform 101 course on Claude Academy. It holds three lessons, listed in this order: "The agent loop explained", "What is tool use?" and "What is thinking?". The part comes after the opening group of lessons, "What is the Claude Platform?", and before the group titled "Extending your agent".